Before approving an afternoon of setup work, Yuki, an IT operations lead at a publishing house, asks a colleague exactly which pieces an automated setup will handle. The team plans to connect Claude to its private MCP server, and she wants the list in advance.

Her colleague intends to use MCP Tunnels, a Claude marketplace plugin that connects Claude to a private MCP server through an Anthropic MCP tunnel. The plugin's `/create-docker-mcp-tunnel` command drives the Docker Compose quickstart end to end, and the listing names four things that the quickstart covers:

- certificates
- proxy config
- cloudflared
- a verifiable sample server

These four items answer Yuki's question. The last one means that the quickstart comes with a sample server of its own, which the MCP Tunnels listing describes as verifiable.